A scheduled job that manages organization members and workspaces on Claude Platform calls the Admin API, which also handles invites and API keys. To run it on a Workload Identity Federation token, point the federation rule at a service account whose `organization_role` is `admin`, since the required scope must target such an account. The resulting access is full except for a few requests, and the `oauth_scope` value that provides it is `org:admin`.